A runbook step that proved wrong needs to reach the incoming oncall along with its correction, and so do planned maintenance, a flaky dependency to distrust, and a customer who is mid-migration. Repeated requests handled by the outgoing oncall earn one line if they amount to a pattern, as in "access requests ×4, all for the same dashboard `<link>`". Such entries are kept dated, concrete and short under the heading Notes for next oncall, in the template of the `oncall-handoff` skill in Anthropic's claude-tag-oncall plugin.